**Direct Claude API user here. Which APIs accept my uploaded files?**

*No cloud provider involved, just an Anthropic API key. I'd like to know where a file I've uploaded can be used.*

Two APIs accept them, and on the Claude API the Files API has the status Available for both, across all models.

- **Messages API:** refer to the file by its `file_id` in a `document`, `image` or `container_upload` block.
- **Managed Agents:** mount the file in the session's sandbox as a session resource (read-only, under `/mnt/session/uploads`), or refer to its `file_id` in an `image` or `document` block of a `user.message` event.

In Messages requests, the model you choose still has to support the file's type. Images work on all current Claude models.